Jonas looks at the "Engineering" group in his company's Claude Enterprise organization and finds six people, though the department has two hundred. In the identity provider, Engineering contains the Mobile, Platform, and Data teams as groups inside it, and only six leaders were added individually.

The cause is how SCIM group sync works. Claude supports direct group memberships only. When an identity provider nests groups inside other groups, those relationships are ignored as memberships are pushed via SCIM, and only direct members appear in Claude. The six leaders are Engineering's direct members.

Providers differ, however. Some flatten nested memberships before pushing them, which makes members of child groups appear as direct members of the parent. Jonas should check his provider's SCIM behavior to confirm which applies, since it decides whether Mobile, Platform, and Data staff show up under Engineering.